`BetaScreenshotResult` is the return type of the `screenshot` member in a custom driver for Claude's browser use tool, whose toolset class is in beta. It holds base64 image data and a media type, spelled `media_type` in Python and `mediaType` in TypeScript. The member's input, `BetaBrowserScreenshotInput`, has a `tab_id`. Below, `png_base64` belongs to your own backend wrapper.

```python
def screenshot(
    self, context: BetaToolsetCallContext, input: BetaBrowserScreenshotInput
) -> BetaScreenshotResult:
    data = self.backend.png_base64(input.tab_id)
    return BetaScreenshotResult(data=data, media_type="image/png")
```